**Q: Our team has a particular way of writing weekly reports. Can I teach Claude that process once and share it? I'm not technical.**

That is what Skills are for. A Skill is a reusable instruction set that teaches Claude a specialized workflow or domain expertise, such as your reporting process. You can build a custom Skill in either of two ways: through natural conversation or through manual configuration. The conversational route lets you describe the process to Claude instead of configuring it by hand. For sharing, organizations can provision Skills, which means deploying them across teams and managing an organizational skills catalog.